**Q: Salesloft AI email task via Common Room: drafts are preview only, right?**

Right. A Salesloft AI email task is a RoomieAI email that its owner reviews and sends from Salesloft, RoomieAI being the part of Common Room that writes the message. For this destination, the contact-actions skill in the Common Room plugin treats message drafts as a preview only. It gives Claude two instructions: omit messages from the run, and tell the seller to edit the email in Salesloft before sending. Any change of wording is therefore made in Salesloft, where the rep sends the email.